Usage looks odd at a sports-statistics site. Only the match-recap writer was meant to call Claude, but a log-shipping pod on the same k3s cluster also obtains credentials when a curious engineer tries it.

The cause sits in the Workload Identity Federation (WIF) setup. A federation rule decides which Kubernetes service account tokens can be exchanged for an Anthropic token, and this rule has `subject_prefix` set to `system:serviceaccount:*`. That value matches every service account in the cluster, so any pod can obtain a federated Anthropic token.

Lock the `match` block to the narrowest scope that fits, which here is one service account and one audience:

```json
"match": {
  "subject_prefix": "system:serviceaccount:recaps:recap-writer",
  "audience": "https://api.anthropic.com"
}
```

The same audience must be set on the pod's `serviceAccountToken` projection. Without an `audience` matcher, the rule also matches default-audience tokens, which every pod already has projected.